An exam-question generator for driving schools has one model draft questions and consult another on hard cases. The developer upgraded the drafting model to `claude-fable-5-2`, left the consulted one on Claude Fable 5.1, and got a 400 `invalid_request_error`.

This setup is the advisor tool, which is in beta. The executor does the work, and the advisor must be at least as capable. A Claude Fable 5.2 or Claude Mythos 5.2 executor accepts just two advisors, `claude-fable-5-2` and `claude-mythos-5-2`. Claude Fable 5.1 and Claude Mythos 5.1 are both rejected.

The fix is setting `model` in the advisor tool definition to one of those two IDs. That counts as an edit to `tools`, so it belongs in new conversations: sending earlier thinking blocks back afterward fails the prefix check, by default with a 400 error. A Claude Fable 5.2 advisor also returns its advice encrypted.